**Vaults in Claude Managed Agents and the call that reads one**

A vault, in Claude Managed Agents, is an object that stores credentials for agents to use during sessions. The Claude API represents it with the type `BetaManagedAgentsVault`. When an application knows which vault it wants and needs that vault's record, it calls Retrieve a Vault, an endpoint in the beta part of the Claude API:

```
GET /v1/vaults/{vault_id}
```

The method is `GET`, and each request fetches a single vault. The caller chooses the vault through the endpoint's one path parameter, `vault_id`. It is a string, and its value is the unique identifier of the vault to retrieve. The braces in the path mark where that value goes, so a vault whose ID is `vlt_011CZkZDLs7fYzm1hXNPeRjv` is addressed as `/v1/vaults/vlt_011CZkZDLs7fYzm1hXNPeRjv`.

Three request headers are defined for the endpoint, and each of them is marked optional:

| Header | Type |
|---|---|
| `anthropic-version` | string |
| `anthropic-beta` | array of AnthropicBeta values |
| `anthropic-workspace-id` | string |

Two of the three take a plain string. The header `anthropic-beta` differs, since its type is an array of AnthropicBeta values.

What comes back is a `BetaManagedAgentsVault` object, the same type that defines a vault. A developer who reads the name can take both facts from it: the object belongs to Managed Agents, and it is part of the beta API.